A flight-tracking hobby site has one line at the bottom of its agent's instructions that gives the key for an aviation data service. The developer figures it is harmless, since site visitors never see those instructions.

In Claude Managed Agents, an API key does not belong in the system prompt or in a user message. Prompts and messages are stored in the session's event history, returned by `events.list()`, and included in compaction summaries. A secret placed there is durably persisted and readable via the API for the life of the session.

Two alternatives keep the key out of that history. In a cloud environment, a vault `environment_variable` credential shows the agent's shell an opaque placeholder and substitutes the real secret at egress; self-hosted sandboxes don't yet support it. Otherwise, a custom tool lets the site's own process make the call with its key and return `user.custom_tool_result`.